The pia-generation skill, in the privacy-legal plugin of Anthropic's claude-for-legal repository, sets a quality standard for the risks listed in a Privacy Impact Assessment. Risks should be "specific and tied to the design," not generic. Its stated reason is that bad risks pad the document and train readers to skim. The target it gives is "2-5 real risks, not 15 padded ones."